**Decision guide: where to look in the Claude Help Center**

*Is the question about beginning to use Claude for everyday conversations, for projects, or with files?* If so, the place to open in the Claude Help Center is the collection called Claude. A collection is a set of help articles grouped under one heading, and this one is devoted to getting started with Claude in those three settings. It contains 97 articles, sorted into seven groups, so the next step is to match the question to a group's title.

- A person who is new to Claude can begin with **Get started with Claude**, which has 8 articles.
- For a question about an account, the matching title is **Account management**, with 17 articles.
- When the subject is managing conversations, choose **Conversation management**, a group of 12 articles.
- Someone asking what Claude offers or can do should try **Features and capabilities**, the biggest group at 44 articles.
- Questions on settings or personalizing Claude point to **Personalization and settings**, which holds 6 articles.
- If something is not working, go to **Troubleshooting**, the shortest group, with 4 articles.
- For usage or a limit, there is **Usage and limits**, also 6 articles long.

*What if no group title mentions the topic?* None of the seven groups has "projects" or "files" in its name, but both topics are within the Claude collection's stated scope, alongside everyday conversations. A person with a question about starting a project or working with a file in Claude is therefore still in the right collection.